**Showing each change's share after solo tests**

After timing concurrent tool calls and a shorter prompt separately on a Claude API application, a team keeps both and wants to show what each gave. The numbers already exist: each change has the ratio recorded in its individual comparison with the unchanged setup, and no billed run is made merely to fill in a report. Those ratios are quoted as the contributions. So that nobody reads them as effects inside the combined configuration, each is marked as measured alone.